A graduate student has a small containerized tool server on her laptop and points her tunnel at `127.0.0.1`. The proxy will not forward anything to it.

This is the default behavior of Anthropic's mcp-proxy for MCP tunnels. It refuses public and loopback upstreams as SSRF (server-side request forgery) protection. The upstream, meaning the MCP server that the proxy forwards to, has to meet two conditions. It must be reachable from the proxy container, and it must resolve to an RFC1918 private address: `10/8`, `172.16/12` or `192.168/16`. An address outside those ranges produces the log line `IP validation failed: <ip> is not a private address`.

The `/create-docker-mcp-tunnel` command in the mcp-tunnels plugin handles a containerized server like hers by adding it as a service in the same `docker-compose.yaml`, so that it shares the Compose network with the proxy.